Aiko, a QA engineer, opened the one-time link her organization's owner sent and entered the staging service's token. An hour later, requests from Claude Code sessions still do not use it, and she suspects that she mistyped something.

This can be the normal state after using an agent proxy provisioning link, which lets a non-owner put a credential into an agent proxy profile. Submission creates the credential together with a disabled rule. The credential takes traffic only after an organization owner enables it, so Aiko's next step is to ask the owner.

Her submission can be confirmed in the Compliance API activity feed, `GET /v1/compliance/activities`. It appears as `ccr_agent_proxy_provisioning_link_submitted`, which tracks the lifecycle of the link. The credential itself additionally emits `ccr_agent_proxy_credential_created`, so one submission produces both activity types.